Overnight, an agent session for a property-management app failed with a server error. The on-call developer wants to report it to Anthropic, but the app's logs say only "request failed at 02:14."

What was needed was in the response. Error bodies from Claude Managed Agents endpoints (beta, header `managed-agents-2026-04-01`) include a `request_id` at the top level, next to `type` and `error`:

```json
{
  "type": "error",
  "error": { "type": "api_error", "message": "..." },
  "request_id": "req_011CRv1W3XQ8XpFikNYG7RnE"
}
```

This ID lets Anthropic trace the request end-to-end, so it belongs in any issue reported to Anthropic. The fix in the app is to have the error handler log `request_id` along with the HTTP status and the inner `error.type`. The next report can then quote the exact `req_...` value for the call that failed.